**Textbook passage: reasoning depth in a long-running Claude agent**

An agent that investigates a codebase does uneven work. Listing a directory needs little thought, while interpreting a failing test may need a great deal. Adaptive thinking, in which Claude determines on each request whether to reason and for how long, matches this pattern because the decision begins afresh with every request. In a tool loop, meaning the cycle in which Claude calls a tool, receives the result and continues, thinking may appear ahead of the first call, after any result, or at no point. Agent code therefore has to process responses that contain thinking blocks as well as responses that lack them.

The developer influences these decisions mainly through effort. Its three upper levels differ as follows. At `high`, Claude thinks on most requests that benefit and goes deep on complex ones. The `xhigh` level is intended for long exploration, and Claude thinks both more readily and more deeply there than at `high`. At `max`, Claude is the most ready to think and thinks the most deeply, and nothing caps the length of that thinking except `max_tokens`. Even `max` does not guarantee a thinking block, and neither does any other level.

A single depth rarely fits a whole session. Suppose the agent spends its early turns gathering files and then reaches a hard diagnosis, in a conversation that is being cached. Per-message effort is the feature for that case: it is what to use when the right depth of thinking changes partway through a cached conversation.